**`api_actor` entries for Connectors API writes**

`api_actor` is how the Compliance API's Activity Feed identifies an Enterprise Admin API key that approves or denies a connector request, or sets or removes a block, through Claude Enterprise's beta Connectors API. The feed records the write in the key's organization. Reads record no activity, and neither do writes that change nothing. A key needs `read:compliance_activities` or `read:org_audit` to read the feed.